**Sign in first when a task involves a web portal**

A procurement portal or similar site that requires a login should be signed into by you before the task begins. The reason is that Claude operates inside the browser session you have already authenticated. This step applies to any Cowork task that does its browser work through the Claude in Chrome connector.